Four workers that each send 200 Compliance API requests a minute under one parent organization add up to 800, above the shared limit of 600, even when they use separate keys or belong to different linked organizations. A scheduled poller of the Activity Feed is therefore sized by its combined rate, kept under the shared limit. To ease off before a 429 arrives, it monitors the budget left in the current window, reported in `anthropic-ratelimit-requests-remaining`.